**Configuration review: settings that limit a Claude Desktop migration to Claude Enterprise**

An administrator asked why test computers moving from a cloud provider to Claude Enterprise received less than expected. The setup under review:

| Item | State |
|---|---|
| `isDesktopExtensionSignatureRequired` | `true` |
| `allowedWorkspaceFolders` | leaves out some project folders |
| Skills settings | off |

**Signature requirement.** This value alone stops every desktop extension from migrating. Setting `isDesktopExtensionEnabled` or `developerModeEnabled` to `false` in the Claude Enterprise configuration has the same effect, as does having desktop extensions off for the organization.

**Workspace folders.** Tasks and projects normally migrate automatically with their folders, together with chats (which appear as tasks), app preferences, local MCP servers, and most desktop extensions. Session and project folders that `allowedWorkspaceFolders` leaves out are not migrated. A few system or network folders are skipped too, and users can attach most of those again.

**Skills settings.** While these are off, skills and user-uploaded plugins stay behind. Turning them on still excludes skills that have plugin components or an unreadable header, or that exceed about 10 MB or 200 files.

Plugin marketplaces wait on the same settings. A marketplace qualifies if the user added it over HTTPS from github.com, gitlab.com, bitbucket.org, or a GitHub Enterprise host the organization connected to Claude, and if Claude can access the repository. Users then install plugins in **Plugins** or **Customize > Plugins**. Other marketplaces, plugins users didn't upload, and remote connectors have to be set up again.